Elena has never used Claude, but she is starting a solo bookkeeping practice and has decided to begin with a paid individual subscription. She assumed she would have to spend time on a free account and upgrade afterward.

A new user can choose the Claude Max plan, the paid plan for individual consumers with 5x and 20x usage tiers, while setting up the account. Elena's steps are:

1. Visit claude.ai.
2. Create a new account.
3. Select the Max plan option during the onboarding process.
4. Choose a usage tier, 5x or 20x.
5. Enter payment information.
6. Confirm the subscription.

If Elena were instead arranging Claude for an organization's team, the Team and Enterprise plans would be the ones to consider.